"Match the depth of PRD-bulk-export.docx" is an example of pointing Claude Cowork at an existing PRD (product requirements document) that the user already trusts. The reference hands Cowork the user's quality bar. Cowork matches that document's structure and depth in the new draft instead of guessing at both. The reference file goes in the working folder, the folder on the user's machine that Cowork reads from, so a recent PRD whose depth the user likes is the one to choose.